**How to set up a new workspace in the Claude Console**

These steps create a Claude Platform workspace, staff it, and open it. A workspace is a division of an organization's API usage, such as one project or environment. You need to be an organization admin, because no other role can create workspaces.

**Create the workspace**

1. Go to the Workspaces page at `platform.claude.com/settings/workspaces`.
2. Click **Create workspace**, which opens `platform.claude.com/settings/workspaces/new`.
3. Type a name and pick a color. The color is for visual identification.
4. Click **Create workspace** to finalize.

**Add the people who will use it**

Organization users and developers do not get access automatically, so an admin adds each one.

1. Open the Members page at `platform.claude.com/settings/members`.
2. Click **Add to workspace**.
3. Choose the workspace, the organization member, and the workspace role that the member should hold.
4. Confirm by clicking **Add to workspace**.

On Claude Platform on AWS and Claude Models on Google Cloud (Anthropic managed), this member step does not apply, because the cloud provider's identity and access management controls API access there.

**Switch to the workspace**

Open a Console page that belongs to a workspace, for example Files at `platform.claude.com/files`. The workspace picker in the sidebar changes which workspace you are in.

**Set limits**

Expect to visit two places if you want to cap both cost and traffic. The spend limits of a workspace and its rate limits are configured on different Console pages.